**Q: I pay for Max and use Claude Code from that account. I thought only chats in the Claude app could be used for training, so my coding sessions are left out, right?**

That isn't how it works. On the consumer plans (Free, Pro, Max, and Ultra), Anthropic gives you a setting that decides whether your data can be used to improve future Claude models. When that setting is on, Anthropic trains new models on data from your account, and this includes what you do in Claude Code while using that account. The choice is yours, and you can change your privacy settings at any time at claude.ai/settings/data-privacy-controls. Commercial users, such as those on Team and Enterprise plans or the API, fall under a different policy.